**Continuing a Messages API agent without resending compacted history**

When server-side compaction summarizes a long Messages API conversation, the server discards the earlier history. Resending it is pure overhead, and on long runs it can exceed the 32 MB request-body limit. A client loop therefore sends Claude's whole response back as an assistant turn and trims what came before the latest compaction, keeping the first user message so the request still starts with a user turn. The Claude Cookbook's Python agentic search harness, published June 25, 2026, does the trimming with its `truncate_to_last_compaction` helper before each further call:

```python
messages.append(
    {
        "role": "assistant",
        "content": [b.model_dump(exclude_none=True) for b in response.content],
    }
)
messages[:] = truncate_to_last_compaction(messages)
```

The helper itself:

```python
def truncate_to_last_compaction(messages: list[dict]) -> list[dict]:
    for mi in range(len(messages) - 1, 0, -1):
        content = messages[mi].get("content")
        if not isinstance(content, list):
            continue
        for bi in range(len(content) - 1, -1, -1):
            blk = content[bi]
            if isinstance(blk, dict) and blk.get("type") == "compaction":
                trimmed = {**messages[mi], "content": content[bi:]}
                return [messages[0], trimmed, *messages[mi + 1 :]]
    return messages
```